**Q: I've built plenty of agents, and I'm documenting one for anthropics/agent-sdk-workshop. What experiments does the README template expect me to suggest around an agent's components?**

Two, one that adds a component and one that removes one. They belong in the "Component selection" part, under "What to tinker with", and the template words them with placeholders:

```markdown
- Try adding [sub-agent X] — does it improve [specific thing]?
- Try removing [tool category Y] — what breaks?
```

For the first, name a particular sub-agent to add and the specific thing it might improve, so the reader knows what to check. The second names a category of tools to take away and asks the reader to find out what breaks without it.